Background is section I of the deposition outline template in `/deposition-prep`, a skill in the litigation-legal plugin of Anthropic's claude-for-legal repository. Its questions are closed, and each one covers a single fact. The job of this opening part of the outline is to lock in the facts that are uncontroversial.

```markdown
## I. Background

[Questions — closed, one fact each. Lock in the uncontroversial stuff.]
```